An operations manager is designing a purchasing workflow in which an agent pauses until a person signs off. Approvers often go home before answering, so she asks whether anyone has seen an agent pick the work up properly the next morning.

A customer quoted in Anthropic's announcement of Claude Managed Agents for Amazon Bedrock, a public preview, reported on that case: "In our evaluation, agents ran in a closed VPC with no internet access, and asynchronous business workflows with human approval resumed correctly after waiting overnight." A VPC is a virtual private network space in AWS.

The same customer said the service let it run an advanced agent platform inside the AWS controls it already relies on, such as IAM roles, VPC endpoints and endpoint policies. The overnight result is that customer's own finding from its evaluation.